# Recipe: dependable tool arguments from Claude Opus 5.6 without forcing the call

A scheduling assistant needs Claude Opus 5.6 to produce a booking with fixed fields. Forcing a tool through `tool_choice` is a 400 on this model, as on Claude Opus 5.5, Claude Sonnet 5.6 and 5.5, Claude Fable 5.2 and 5.1, and Claude Mythos 5.2 and 5.1.

**Step 1: pick a route.** The Claude API offers two replacements. One keeps the tool, sets `tool_choice: {type: "auto"}`, tells the model in the prompt to call it, and adds `strict: true` for arguments that are valid against the schema. The other uses structured outputs.

**Step 2: clean the schema.** Both routes involve a schema, and Claude Opus 5.6 and Claude Sonnet 5.6 return a 400 for any keyword that is not part of JSON Schema. Search existing schemas for `nullable`, which is one such keyword.

**Step 3: check the speed setting.** On these two models `speed: "fast"` is rejected with a 400 unless the Fast Mode page lists it for your platform.

**Step 4: read `stop_reason` before using the result.** When output from Claude Opus 5.6 or Claude Sonnet 5.6 never matches its schema, the HTTP status is still 200 and the signal is in the body:

```python
def schema_failed(body: dict) -> bool:
    return body.get("stop_reason") == "schema_enforcement_failed"
```

This Python helper takes the parsed JSON response. Code that checks only the status would pass unmatched output along to the calendar.

**Step 5: cover Amazon Bedrock.** Bedrock surfaces that same mismatch as a 400, so a deployment there handles it in the error path.